**Q: Do I really have to hand-write the loop that answers custom tool calls in Claude Managed Agents, reconnection logic and all?**

Not always. In Python, TypeScript and Go, the SDK's session tool runner can run your custom tool calls for you. It skips calls that were denied or have closed, serves calls from subagents, reconnects, and retries its sends.

The runner doesn't decide approvals. Your own event loop still allows or denies each call that comes back as `ask`, which the `auto` policy can return too. For a client that real users depend on, use the runner if no call needs approval. With `auto` or `always_ask` approvals, for longer calls, or in another language, start from the reference custom tool loop available in Python and TypeScript.